**Q: Could someone show a working snippet that prints a header first and then walks the response body myself, in Python with `claude-opus-5-6`?**

Use `.with_streaming_response` from the Anthropic Python SDK:

```python
from anthropic import Anthropic

client = Anthropic()

with client.messages.with_streaming_response.create(
    max_tokens=1024,
    messages=[{"role": "user", "content": "Name three rivers"}],
    model="claude-opus-5-6",
) as response:
    print(response.headers.get("request-id"))

    for line in response.iter_lines():
        print(line)
```

The `with` statement is mandatory, because the context manager is what makes sure that the response is reliably closed. Inside it, `response.headers.get("request-id")` fetches the header and `response.iter_lines()` yields the body one line at a time.

This pattern streams the HTTP response body under your control. Receiving Claude's output as events is a separate streaming feature of the SDK.